**Each turn I'd like to move the most relevant tool to the top of the list. Will that shuffling cost me Claude's earlier reasoning?**

It won't, as long as position is all that changes. The Claude API's preserved-thinking prefix check, run by models such as Claude Fable 5.1, decides whether a replayed thinking block still matches the conversation before it, and tool order does not break that check. What it compares is each tool's full definition: name, description and `input_schema`. Make sure that your ranking step only sorts. If it also trims low-ranked plain tools from the list, you get `tool_set_changed`, and if it rewrites a description, you get `tool_schema_changed`. Either one invalidates the thinking minted before the change.